**Does every API my managed agent depends on need a secret stored somewhere in Claude Managed Agents?**

Only the ones whose key the agent itself holds. When your application keeps the key and makes the call, no vault credential is needed. A support agent is a good example: it reads a ticket and drafts a reply, while your application runs the order lookup with its own key for the order API. For secrets the agent does need, store them in a vault and pass the vault's ID in `vault_ids` when you create the session or deployment (`vaultIds` in Java, `vaultIDs` in PHP, `VaultIds` in C#, `VaultIDs` in Go). Never place keys in system prompts, agent definitions, or messages. Managed Agents is in beta.